Claude Code 2.1.31 improved the system prompts of Anthropic's agentic coding tool so that they more clearly guide the model toward the dedicated tools Read, Edit, Glob and Grep instead of the bash equivalents `cat`, `sed`, `grep` and `find`. The changelog gives the effect as reducing unnecessary bash command usage. An earlier release, 2.1.21, had already improved Claude to prefer the file operation tools Read, Edit and Write over cat, sed and awk.